Files that vanish in the middle of a Claude API code execution task can be a sign that a paused turn was resumed in a fresh sandbox. A manual loop that resends the conversation after `stop_reason: "pause_turn"` without identifying the earlier container gets a new one, which lacks whatever was written before the pause. Passing the last received `container.id` in the request's `container` parameter avoids the loss.